**Can staging share production's file bucket?**

*Our staging server for self-hosted Claude Managed Agents runs on a clone of the production database. Pointing it at the same bucket seems convenient, since the file records would match.*

Don't do it. The file store, which is the bucket or directory holding file contents for the Files API (in preview on self-hosted Claude Managed Agents servers), should be accessible to one deployment only.

Your setup is exactly the risky one. A server running on a copy of your database, staging being the typical example, can delete your files if it's able to reach the store. Grant access to the production store only to the production deployment, and keep the staging server away from it.